**Q: What did Parcha see as wrong with how compliance analysts research companies and people?**

Parcha, a maker of AI compliance tools for banks and fintechs, recognized that compliance analysts at every institution spend hours doing open-source research on businesses and individuals using Google. Anthropic's customer case study on Parcha names three drawbacks of that work: it is time-consuming, it is unauditable, and it is difficult to standardize. The case study treats this as a need that went beyond Parcha's enterprise clients, since it applies to analysts at any institution. Parcha went on to build an agentic open-source intelligence research product with the Claude Agent SDK.